Several pictures and one question fit into a single call to the Claude API from C#, and the pictures don't need to share a source type. Below, two linked photos and one base64 PNG go to `claude-opus-5-6` with `MaxTokens = 1024`. Each picture is an `ImageBlockParam`, the question is a `TextBlockParam`, and the awaited method that sends them is `client.Messages.Create`.

```csharp
using System;
using System.Collections.Generic;
using System.IO;
using Anthropic;
using Anthropic.Models.Messages;

AnthropicClient client = new();
string sketch = Convert.ToBase64String(File.ReadAllBytes("sketch.png"));

var response = await client.Messages.Create(new MessageCreateParams
{
    Model = "claude-opus-5-6",
    MaxTokens = 1024,
    Messages =
    [
        new UserMessageParam
        {
            Content = new List<ContentBlockParam>
            {
                new ImageBlockParam { Source = new UrlImageSource { Url = "https://example.com/chair-a.jpg" } },
                new ImageBlockParam { Source = new UrlImageSource { Url = "https://example.com/chair-b.jpg" } },
                new ImageBlockParam { Source = new Base64ImageSource { Data = sketch, MediaType = MediaType.ImagePng } },
                new TextBlockParam { Text = "Which chair matches the sketch?" },
            },
        },
    ],
});
```